Getting a newly connected M5Stack ESP32 board to boot into user software takes four steps: finding it on USB, working out which model it is, writing UIFlow 2.0 firmware to it, and copying a bundle of MicroPython apps into `/flash/`. For the Cardputer, Cardputer-Adv, Core, CoreS3 and Stick, that whole cold-start sequence is automated by a skill called m5-onboard. The skill is shipped in the cwc-makers plugin, which is kept in the GitHub repository anthropics/claude-plugins-official.